**Q: Getting `Failed to authenticate. API Error: 401` from Claude Code behind our LLM gateway. I'm about to reissue the developer's key. Is that the fix?**

Read the gateway log first, because the developer key may be fine. This message means Claude Code sent a credential and something rejected it, and the log shows where the rejection happened.

If the `401` names `api.anthropic.com` or your provider's endpoint, the request passed through the gateway and reached the upstream provider. The developer key worked in that case. What failed is the provider credential, which the gateway holds and uses when forwarding requests: it is either wrong or still a placeholder. Correct it on the gateway, since a new developer key wouldn't change the result.